# Design note: configured URLs and the firewall in Claude Desktop on 3P

Several settings in Claude Desktop on third-party (3P) change where inference traffic goes. The perimeter firewall has to allow the hosts of the configured provider, and conversation content is sent to the model inference host, so a changed URL means a changed rule.

**Base URL settings replace a default host.**

| Provider | Default inference host | Replaced by the host of |
| - | - | - |
| Google Cloud's Agent Platform | `<region>-aiplatform.googleapis.com` for single regions | `inferenceVertexBaseUrl` |
| Amazon Bedrock Mantle | `bedrock-mantle.<region>.api.aws` | `inferenceBedrockBaseUrl` |
| Microsoft Foundry | `<resource>.services.ai.azure.com` | `inferenceFoundryBaseUrl` |

Agent Platform has other defaults that don't follow the single-region pattern. The `global` region uses `aiplatform.googleapis.com`, the `eu` multi-region uses `aiplatform.eu.rep.googleapis.com`, and the `us` multi-region uses `aiplatform.us.rep.googleapis.com`.

Microsoft Foundry lists a second host, `login.microsoftonline.com`, for Entra ID auth. It is needed only with interactive sign-in.

**The Gateway provider is defined by its URL.** Its model inference host is whatever host `inferenceGatewayBaseUrl` names.

**Configured URLs can leave port 443.** A URL that an admin supplies, such as `inferenceGatewayBaseUrl` or `otlpEndpoint`, can name a different port, and `otlpEndpoint` can use plain `http://`. The allowlist that you export from **Egress** in the in-app configuration window shows an entry of this kind as `host:port`. A gateway URL of `https://gateway.example.com:8443`, for instance, appears as:

```text
gateway.example.com:8443
```

A rule that permits only port 443 wouldn't cover that entry.